**Q: If I quit Claude Code or jump to another session with `/resume`, will it shut the pages Claude opened in Chrome?**

Only when there's nothing in them. On exit, or when you switch sessions with a command like `/resume`, Claude Code closes the session's Chrome tabs only if all of them are empty new tabs. If even one of the session's tabs has a page loaded, the condition isn't met and Claude Code doesn't close them.

Don't assume `/clear` works the same way. In a local session, `/clear` closes the tabs still tied to the session, open pages included, apart from exceptions such as an agent from that session still running on your machine.